The Zoom plugin for Claude, kept in the `partner-built` folder of Anthropic's `knowledge-work-plugins` GitHub repository, sets an order of work for the Zoom Meeting SDK on macOS. Its practical guidance reads: "Validate default UI join path before custom UI." In other words, joining a meeting through the default user interface (UI) should be checked first, and a custom UI comes afterward. This line is the first of three guidance items in the file `skills/meeting-sdk/references/macos.md`.